Reply text from Claude in Amazon Bedrock sits in the blocks of `message.content`, so a Python script selects a block by type to get a string. The expression `next(block.text for block in message.content if block.type == "text")` returns the first one. The `message` object comes from `client.messages.create`, on a client for the `bedrock-mantle` endpoint:

```python
from anthropic import AnthropicBedrockMantle

client = AnthropicBedrockMantle(aws_region="us-east-1")
message = client.messages.create(
    model="anthropic.claude-opus-5-5",
    max_tokens=1024,
    messages=[{"role": "user", "content": "Suggest a title for a hiking blog."}],
)
reply = next(block.text for block in message.content if block.type == "text")
print(reply)
```

The class in use is `AnthropicBedrockMantle`, and the install command for it is `pip install -U "anthropic[bedrock]"`.